An IT administrator at a logistics company manages Claude for the whole organization. Staff have forwarded him news that the app is changing, and he needs to know whether it could look different for employees tomorrow or whether he will have time to update the internal training guide.

The news concerns the unification of Claude Cowork and chat, which lets people use everything Cowork does from any conversation without choosing a mode first. Anthropic said that Enterprise admins will hear from Anthropic at least 30 days before anything changes for their organization. If his company is on the Enterprise plan, he can expect that notice and a minimum of 30 days to prepare. Anthropic described the rollout as starting with Pro, Max, and Ultra plans, with Team and Free plans following.